**Q: We checked Anthropic's table of features that get disabled with a customer-managed key, and the beta feature our team likes isn't on it. So it will keep working on Claude Enterprise, correct?**

You can't conclude that from the table. The published list of features that customer-managed encryption keys (CMEK) turn off or change on Claude Enterprise is not exhaustive, so a feature's absence from it is no guarantee.

Beta and research preview features carry two separate risks. They might not be covered by CMEK, meaning their data might not be encrypted with your key, and they can break in CMEK organizations. Go through the list with your team before you set up CMEK, and treat any beta or research preview feature as uncertain unless it is named as covered, as Claude Science (beta) is.